A shipping-label service written in Rust asks Claude to pull addresses out of messy emails. Its developer maintains hand-written structs for the JSON, a retry loop, and a parser for streamed replies, and all three need fixes every month.

The Rust SDK for the Claude API supplies these pieces. At its public beta launch on December 16, 2026, it came with typed requests and responses, streaming, structured outputs, retries, pagination, and OpenTelemetry tracing. Typed requests and responses replace the structs, and the built-in retries and streaming replace the other two.

```bash
cargo add anthropic
```

Three authentication methods were accepted: an API key, Workload Identity Federation, or an `ant` CLI profile. The developer could use a CLI profile on a laptop and one of the other two in deployment. Minor releases can include breaking changes until version 1.0.